**Q: We're on Bedrock with telemetry off, and I'd written off MCP tasks as unavailable to us. Has that changed in the TypeScript Agent SDK? What about subagents?**

It changed in version 0.3.347 of the Claude Agent SDK for TypeScript. That release added MCP (Model Context Protocol) tasks for subagents, and also on Bedrock, Vertex and Foundry or with telemetry off.

The addition came with two session requirements. The session needs streaming input, and it needs this environment variable:

```bash
CLAUDE_AUTO_BACKGROUND_TASKS=1
```

If MCP tasks do not show up in your Bedrock session or for its subagents, confirm the SDK version, the variable and streaming input.